**Q: Run aborted with "mock call budget exceeded" and a score of 0. What do I change?**

Raise `max_turns` in the case. In Claude Code's `claude plugin eval`, all `type: agent` mocks in a run share one call budget equal to four times the case's `max_turns`. A call past that budget aborts the run with score 0 and gives "mock call budget exceeded" as the reason.

At the default of 10 turns the budget is 40 calls, and calls answered from `.replay/` recordings count too. For a skill that makes many calls to agent mocks, a higher `max_turns` enlarges the budget: 20 turns gives 80 calls. The case's `mock budget` progress line prints the budget in effect.